**Q: I'm new to the Brand Voice plugin for Claude Cowork. What does its discover-brand skill actually do?**

The discover-brand skill orchestrates an autonomous hunt for brand materials across the enterprise platforms a company has connected. Those can include Notion, Confluence, Google Drive, Box, Microsoft 365 (SharePoint), Figma, Gong, Granola and Slack. The skill acts as the coordinator, and a separate agent, also named discover-brand, does the legwork: it searches the connected platforms, triages the sources it finds, and produces a structured discovery report. That report includes open questions alongside the findings.